After a week of reading about competing diabetes trials, a founder at a small biotech company has pages of notes and no clear picture of what a typical study looks like. Anthropic's clinical-trial-protocol skill, in the healthcare plugin, has Claude turn this kind of research into actionable insights under five headings. Study design covers the most common design, comparators, blinding and phases. Endpoints covers primary and secondary endpoints, how they are measured and when. Sample size gives the range by phase or study type along with powering considerations. Duration separates the treatment period, the follow-up and the total length. Population lists common inclusion and exclusion criteria, age ranges and disease severity. This synthesis happens in the skill's research step, after similar trials and published protocols have been gathered from ClinicalTrials.gov.